Sofia leads a mobile team and wants to tag an agent on a ticket, or assign it one, and get a comment back.

The `linear/` quickstart in Anthropic's claude-quickstarts repository does this with Claude Managed Agents. It answers `@mentions` and assignments in Linear issues with a comment, over a stateless Bun webhook bridge on Linear's Agent Platform. The flow has three steps:

1. The `AgentSessionEvent` creates a session, storing the Linear session and organization IDs in session `metadata`.
2. The handler posts a "thought" inside Linear's 10-second window.
3. The `session.status_idled` webhook reads that metadata back to post the reply.

Installation goes through Linear OAuth with `actor=app`. Sofia should note that the first workspace to install owns the bridge. If a run goes off course, Stop in Linear interrupts the running session.